`null` is a valid value for `files`, `generated_files` and `artifacts` on any message that Get chat messages returns in the Claude Compliance API (Claude Enterprise only). The documented example response omits the `null` arrays, but parsers must still accept them. Besides its text content, a message carries these items only when present: uploaded files (typically on user messages), tool-generated files, and artifacts the assistant produced or updated (typically on assistant messages). In Python:

```python
for message in response["chat_messages"]:
    uploads = message.get("files") or []
    generated = message.get("generated_files") or []
    artifacts = message.get("artifacts") or []
```